**Q: Python MCP server. How do I register a prompt?**

Put the `@mcp.prompt` decorator on a function and pass it a `name` and a `description`. If you have already defined tools or resources on a Model Context Protocol (MCP) server in Python, the decorator pattern will look familiar, since prompts follow a similar one.

```python
@mcp.prompt(
    name="format",
    description="Rewrites the contents of the document in Markdown format."
)
```

The decorated function goes directly beneath it and returns the messages that make up the prompt. Here the prompt is named `format`, and its description states that it rewrites a document's contents as Markdown.